**Your job and Anthropic's job: OAuth for MCP servers in Claude Managed Agents**

Authenticating an agent to an MCP server over OAuth is shared work. A vault, the Managed Agents credential store, marks the handover point.

| Step | Owner |
|---|---|
| Obtain the first access and refresh tokens | You, by whatever method that MCP server documents |
| Create a vault with `client.beta.vaults.create(...)` | You |
| Store the tokens with `client.beta.vaults.credentials.create(...)` | You |
| Pass `vault_ids: ["vlt_..."]` when creating the session | You |
| Renew the access token before it expires | Anthropic, through `refresh.token_endpoint` |

The two SDK calls live in the beta namespace. You also choose the layout: one vault per tenant or user, or one vault shared by all.

Anthropic can do its part only if the credential describes how to refresh. This `mcp_oauth` credential for Notion's MCP server does:

```json
{
  "display_name": "Notion (workspace-foo)",
  "auth": {
    "type": "mcp_oauth",
    "mcp_server_url": "https://mcp.notion.com/mcp",
    "access_token": "<current access token>",
    "expires_at": "2026-04-02T14:00:00Z",
    "refresh": {
      "refresh_token": "<refresh token>",
      "client_id": "<your OAuth client_id>",
      "token_endpoint": "https://api.notion.com/v1/oauth/token",
      "token_endpoint_auth": { "type": "none" }
    }
  }
}
```

Inside `auth`, the `refresh` block is a sibling of `type`, `mcp_server_url`, `access_token` and `expires_at`. Ahead of expiry, Anthropic posts a `refresh_token` grant to the URL in `token_endpoint`, and the agent keeps its access.

If the server gave you an access token with no way to refresh it, leave `refresh` out entirely. The credential is still usable, but nothing renews it, and the agent loses the server when that token expires.